**Test plan for a Ruby wrapper around Claude Message Batches**

A Message Batch is a group of Claude API requests submitted together, with results read after processing ends. This plan covers a small wrapper class built on the Claude Ruby SDK. The tests replace `client.messages.batches` with a hand-written double, and the double is only useful if it matches the real SDK in the ways below.

**1. Method surface.** Give the double five methods: `create`, `retrieve`, `results_streaming`, `cancel` and `list`. Leave out `results`. The Ruby SDK has no `batches.results`, and a double that offers one would let a broken call pass the test suite.

**2. Value types.** Fixtures must use Symbols for `processing_status` and for each result's `type`, for example `:ended`, `:succeeded` and `:errored`. If a fixture returned the String `"ended"`, wrapper code comparing against that String would pass in tests and then never match against the real SDK.

**3. Waiting.** The wrapper blocks with this line, which fetches the batch again after every 60-second pause:

```ruby
sleep 60 until client.messages.batches.retrieve(batch.id).processing_status == :ended
```

Stub `sleep`, have `retrieve` report `:ended` on its third call, and assert three retrievals and two pauses. Add a case where the first retrieval is already `:ended` and assert no pause.

**4. Every result type.** Stream four fixture entries through the wrapper's dispatcher:

| Fixture type | Expected branch |
|---|---|
| `:succeeded` | `when :succeeded` |
| `:errored` | `when :errored` |
| `:canceled` | `else` |
| `:expired` | `else` |

The last two share one branch of `case result.type`:

```ruby
case result.type
when :succeeded then handle_reply(entry)
when :errored   then handle_error(entry)
else puts "[#{entry.custom_id}] #{result.type}"
end
```

Assert that the `else` output names the actual type, so that a canceled request can be told apart from an expired one in the logs.